**How to tell a business owner which numbers to trust**

These steps follow the reporting advice in "Absent is not zero," a shared file in Anthropic's Small Business plugin for Claude.

1. **Know the misreadings to avoid.** The file lists nine instances of one mistake across nine different connectors. Among them, inventory tracking switched off for a variant was read as a product nobody buys, when it was the best-selling coffee in the catalogue. A processor balance of `available: 0` was read as no money at that processor, while USD 3,071 was pending and landing in two days. Four older unprocessed payrolls were read as one payroll due, hiding four periods in which nobody got paid.

2. **Leave out the mechanism.** What the owner needs is to know which figures are reliable.

3. **Disclose a choice between conflicting counts.** An order-of-magnitude difference between two endpoints describing the same thing means that one of them measures something else. That is a finding, and the skill names the one it used and the reason instead of picking silently. The file's example reads:

> "Shopify's inventory report shows far fewer units sold than its sales report, so tracking looks switched off on most variants. I used the sales figures for velocity and the inventory figures only for stock on hand."

4. **Name the gap and stop.** When something genuinely cannot be determined, the skill says that and adds no figure in its place. In the file's words, "A named gap is useful. A fabricated zero is worse than silence." It gives two reasons: the owner acts on the number, and these outputs are forwarded to banks, boards and accountants.